# Starting points versus hard limits for Claude Code

Priya heads security at a logistics company, and she wants some coding agent rules to be a starting point that engineers can extend and others to be fixed. Anthropic's "The enterprise guide to securing coding agents," dated November 23, 2026, describes two central configurations for Claude Code beyond the defaults. "Baseline" gives developers alternative defaults, or a starting point they can add to individually. "Locked" sets rules that cannot be changed at the developer level, and the guide says locking is what turns a written policy into an enforced security control.

Where Priya makes the change depends on where a session runs. Local sessions, the ones on a developer's own machine, are configured in managed settings. Cloud sessions, which run in an environment Anthropic manages, are configured in claude.ai admin settings.